**Design note: a starter file for Claude beta features in C#**

*Context.* A team tries out beta features of the Claude API from C# and wants a single starter `Program.cs` for the Anthropic C# SDK. A beta feature is anything behind an `anthropic-beta` header.

*Template.*

```csharp
using System;
using Anthropic;
using Anthropic.Models.Beta.Messages;

AnthropicClient client = new();

var response = await client.Beta.Messages.Create(new MessageCreateParams
{
    Model = "claude-opus-5-6",
    MaxTokens = 4096,
    Betas = ["<beta-flag>"],
    Messages = [ new BetaUserMessageParam { Content = "..." } ],
    // Tools = new BetaToolUnion[] { new BetaSomeTool { ... } },
});

Console.WriteLine(response);
```

*Client path and namespace.* The template calls `client.Beta.Messages.Create` and imports `Anthropic.Models.Beta.Messages`. The pair `client.Messages` and `Anthropic.Models.Messages` serves non-beta requests. The overall shape of the request is the same on both paths, which lets anyone who has written a non-beta call read this one.

*Flag.* `Betas` takes the feature's beta flag, and `<beta-flag>` marks where it goes. For context editing, as one example, the line becomes `Betas = ["context-management-2025-06-27"]`, and the feature's own fields are then added to the request.

*Messages.* User turns are `BetaUserMessageParam` objects. When code is copied in from a non-beta program, change `UserMessageParam` to the beta type.

*Tools.* The `Tools` line stays commented out until a tool feature needs it. On the beta endpoint, tools travel as an array of `BetaToolUnion`. No class is actually named `BetaSomeTool`; substitute the real beta tool class, such as `BetaAdvisorTool20260301` for the advisor tool.